Samira's bank routes Claude Code through a gateway. She alternates between quick renames and hard debugging, and she has envied friends outside the bank who change the effort level with a keystroke. She would also like to know what a higher level costs before choosing it.

Claude Code 2.1.359 (January 5, 2027) addressed both wishes. It added Shift+Up/Down for effort behind a gateway too, with Opus 5.5, Sonnet 5.5, Haiku 5.5, Fable 5.1 and later versions of each. If Samira's gateway serves one of those models, she can change effort with Shift+Up and Shift+Down.

The release also added the cost of each `/effort` level on Bedrock, Vertex AI, Foundry and gateways. On her gateway setup, Samira can compare what the `/effort` levels cost and pick one to suit the task.